Hoping for twice the capacity, the developer of a meeting-notes app alternates requests between `claude-opus-4-7` and `claude-opus-4-8`. The plan works only if the two have separate allowances.

Claude model rate limits are grouped: several model versions share a single set of limits in a `model_group`. The Rate Limits API shows the membership. On each `model_group` entry, the `models` field lists every model ID and alias that counts against that group's limits. Other group types have `models` set to `null`, which this Python lookup guards against:

```python
import anthropic

client = anthropic.Anthropic()  # Admin API key in ANTHROPIC_API_KEY

def group_for(model):
    for entry in client.organization.rate_limits.list():
        if entry.models and model in entry.models:
            return entry.group.id

print(group_for("claude-opus-4-7") == group_for("claude-opus-4-8"))
```

When both strings appear in the same entry, alternating between them draws on one shared set of limits. The list changes when Anthropic moves a model between groups.